Priya and her brother are pooling savings to bid on a duplex, and he has asked her three blunt questions: how much will it bring in each month, what is the most they should offer, and how much money do they need up front?

The deal calculators in the BiggerPockets plugin for Claude return headline numbers that match those questions. The set is monthly cash flow, cap rate, cash-on-cash ROI, NOI, maximum allowable offer, and total cash needed. For her brother, monthly cash flow addresses the first question, maximum allowable offer the second, and total cash needed the third; cap rate, cash-on-cash ROI and NOI complete the list.

These come from the same calculators investors use on BiggerPockets.com. Priya signs in with her BiggerPockets account, and she needs BiggerPockets Pro or an active free Pro trial to run them.